Reviewing a pull request at a marketing agency, Hana notices that a colleague edited a single word in a Terraform file. The resource type went from `anthropic_workspace` to `anthropic_beta_workspace`, and the description says this "upgrades" the existing workspace. She wonders whether it is safe to merge.

It is not. In the Anthropic Terraform provider (public beta), changing only the type in a `resource` block does not move the workspace. While `deletion_protection` is on, the plan fails; that argument makes Terraform refuse to destroy or replace a workspace. With it off, the plan archives the workspace and creates another one.

Hana asks for the proper move: a `removed` block with `lifecycle { destroy = false }` for the old address and an `import` block for the new one. Before Terraform 1.7, the equivalent is `terraform state rm` on the old address and `terraform import` on the new one.